Making human attention count where it matters most, without removing people from the process, is the goal behind a forecast that agents will learn when to ask for help. Instead of attempting everything blindly, sophisticated agents would recognize situations needing human judgment, flag uncertainty and raise decisions that could affect the business, while humans join only when required. Anthropic describes these as perhaps the most valuable capability developments of 2026 in Trend 4, "Human oversight scales through intelligent collaboration," of its 2026 Agentic Coding Trends Report.